**Five mistaken assumptions about Claude Enterprise plugins**

Integrations built on the Plugins API, which is available to Claude Enterprise organizations only, can go wrong on these beliefs.

**"A plugin's name identifies it across the organization."** A plugin is a package that extends Claude for members with any mix of skills, commands, agents, hooks, MCP servers and CLIs. Its name is unique only within its marketplace, the container that holds it.

**"A marketplace must be set up before the first upload."** An upload that names no marketplace goes to the library marketplace, which is organization-owned and has the source `manual`. The first upload to it brings it into existence.

**"A new version stays hidden until someone promotes it."** By default `served_version_pinned` is `false`, so the version that members are served normally tracks the newest one. The SDK spelling is `servedVersionPinned` in Java and PHP and `ServedVersionPinned` in C# and Go.

**"`served_version_id` always catches up with `latest_version_id`."** These fields point to the served version and the newest version, and they differ while a stored version waits for its content scan. With scanning on, the waiting version needs a `content_scan` of `completed` with `pass` or `warn`, after which it is normally served with no action from anyone. A failed scan or an upload that cancels the wait can mean it is never served, so a loop that polls for matching pointers may never finish.

**"Offboarding a member clears out their plugins."** Plugins in a member's personal marketplace remain in the inventory under that member's `user_id` after removal from the organization. The `owner_user_id` filter still finds them for review and removal. They can outlast the deletion of the account too, so account deletion is not a dependable cleanup step.